`credential_already_exists` is an HTTP 409 error from Claude Tag's beta Create Bundle Credential endpoint, `POST /v1/organizations/claude_tag/bundles/{bundle_id}/credentials`. It appears in `error.details.error_code` when another credential of the same Bundle has the same `allowed_hosts` and the same `path_prefixes`. A credential is a secret for an outside service, `allowed_hosts` lists the hosts it is sent to, and `path_prefixes` lists the starts of the paths it is sent to.